**Q: I use Claude fairly often, but I'm far from an AI expert. I'm guessing Anthropic doesn't need its Claude Campus Ambassadors to know everything, as long as they aren't starting from zero?**

Your guess is accurate. Anthropic expects some level of AI fluency and Claude proficiency for the Claude Campus Ambassadors program, but it says applicants don't need to be an expert on all areas, adding, "We’re here to help." The expectation is more specific for the PhD Track, in which PhD students and postdoctoral researchers lead Claude Science workshops. There, Anthropic is looking for scientists who are actively using Claude in their research.